A developer who wants to run the Claude Platform `ant` CLI with an API key, rather than through an interactive browser sign-in, first gets a key from the Claude Console page at https://platform.claude.com/keys/api-keys. The next step is to place that key in the shell environment, where the CLI looks for it. The variable that must hold the key is named `ANTHROPIC_API_KEY`.